Wedia Group serves clients that include major enterprises and brands, and these clients generate thousands of images and videos every month. All of that content has to be tagged, organized and made searchable in the digital asset management (DAM) system, the platform that holds their visual content. Before Wedia adopted Claude, tagging was done manually. According to Anthropic's case study, manual tagging at this volume was time-consuming and led to metadata that was inconsistent or incomplete.